# Code review: a `get_alerts` handler written with the MCP Go SDK

A teammate submitted this draft of the weather server's alerts tool, built on the Model Context Protocol (MCP) Go SDK, `github.com/modelcontextprotocol/go-sdk/mcp`. The helper `makeNWSRequest` sends a GET request to the National Weather Service API and decodes the JSON into the given type.

```go
alertsURL := fmt.Sprintf("https://api.weather.gov/alerts/active/area/%s", input.State)
alertsData, err := makeNWSRequest[AlertsResponse](ctx, alertsURL)
if err != nil {
	return nil, nil, err
}
if len(alertsData.Features) == 0 {
	return &mcp.CallToolResult{
		Content: []mcp.Content{
			&mcp.TextContent{Text: "No active alerts for this state."},
		},
		IsError: true,
	}, nil, nil
}
```

**Comment 1: state code.** The reference Go weather server uppercases the two-letter US state code before building the URL. Add `stateCode := strings.ToUpper(input.State)` and format that value instead.

**Comment 2: failed fetch.** The draft passes `err` out as the third return value. The reference server keeps that Go `error` at `nil` and describes the failure inside the result:

```go
return &mcp.CallToolResult{
	Content: []mcp.Content{
		&mcp.TextContent{Text: "Unable to fetch alerts."},
	},
	IsError: true,
}, nil, nil
```

**Comment 3: empty list.** Remove `IsError: true` from this branch. A state with no alerts is a normal outcome, so "No active alerts for this state." goes back as a regular result.

**Comment 4: missing success path.** Format each alert's event, area, severity, description and instructions. Fill blank fields with `cmp.Or`, as in `cmp.Or(props.Severity, "Unknown")`, where `props` holds the alert's properties. Join the alerts into a string named `result` and finish with `return &mcp.CallToolResult{Content: []mcp.Content{&mcp.TextContent{Text: result}}}, nil, nil`.